To keep its warehouse current, an accounting software vendor re-downloads a whole month of Cowork transcripts every night, because some conversations run for days and gain messages long after they begin. The job is slow and mostly repeats itself.

The Compliance API's local session list (Claude Enterprise) has a filter for this: `updated_at.gte`. It bounds by last activity where the `created_at` filters bound by first, returning sessions whose final inference call (a Claude API call made by the client) happened at or after the given time. Passing the time of the previous run finds the sessions active since then. It can be used together with the `created_at` filters, and neither ordering nor pagination changes.

```bash
curl --fail-with-body -sS -G \
  "https://api.anthropic.com/v1/compliance/apps/sessions/local" \
  -H "x-api-key: $ANTHROPIC_COMPLIANCE_ACCESS_KEY" \
  -H "anthropic-version: 2026-10-21" \
  --data-urlencode "updated_at.gte=2026-07-09T00:00:00Z"
```